**I'm fairly new, and my lead asked me to write up our reasons for a big design change. Someone told me Claude's Engineering plugin helps with that kind of document. Does it, and what would I ask?**

It does. Architecture decisions are among the workflows that the Claude plugin marketplace listing for Engineering names, and the document your lead has in mind is probably an ADR, short for architecture decision record. Under the heading "Architecture Decision," the listing offers this example prompt:

"Draft an ADR for migrating our monolith to microservices"

In that example the design change is a migration from a monolith to microservices, and the request is for a draft of the ADR.